Filling in a request template in his team's HTTP client, integration specialist Andrei has to mark each header as mandatory or optional. The request fetches the text of one version of a Claude artifact, and he is unsure which headers belong on the list.

The request is the Download artifact content endpoint of the Claude API's Compliance API, `GET /v1/compliance/apps/artifacts/{artifact_version_id}/content`, which returns an artifact version's full text content for compliance purposes. Two headers are listed for it. The first, `anthropic-version`, is a string and is not marked optional. The second, `x-api-key`, is an optional string.

Andrei therefore makes `anthropic-version` a fixed part of the template, using the documented example's value `2026-10-21`, and flags `x-api-key` as optional. For the credential he follows that same example, which sends `Authorization: Bearer $ANTHROPIC_COMPLIANCE_API_KEY` with the variable holding a Compliance API key.